# Reply to a change request: "Lower the executor's effort, the advisor will cover for it"

**Request.** Our coding agent on Claude Platform uses the advisor tool (beta), through which the model running the loop, the executor, can consult a stronger model. The proposal lowers the executor's effort to cut spend and counts on the advisor to preserve quality.

**Response: hold until measured.**

The proposal assumes that the executor will keep asking for help, and Anthropic's measurements show that this assumption can fail. On SWE-bench Pro, with earlier models, one pairing consulted its advisor on most tasks at default effort and on only a few once effort was reduced. The reduced pairing then scored below the executor working alone at its default effort.

A low-effort executor with an advisor has also lost to the same executor without one. On Chartography, Claude Opus 5.5 at `low` with a Claude Fable 5.1 advisor called the advisor on 1 task out of 300 and scored 61.7. That result was 7 points beneath Opus 5.5 alone at the same effort, a gap larger than run-to-run noise, at roughly equal cost.

**Before this merges, please:**

1. Record how often the executor consults at the current effort and at the proposed effort.
2. If consultations collapse, put the effort back.
3. If consultations are rare, try a system prompt that asks for them, then measure again. It may not work: the suggested prompt made no clear difference for Claude Sonnet 5.5 on 20 SWE-bench Pro problems.
4. Compare the pairing on our own tasks with the same model at lower effort and with the next model down running alone.
5. Schedule a recheck for every model release, since releases shift both the capability gap and the price ratio.